**If the Claude Managed Agents roster tops out at 20, does that mean 20 delegations per session and then I'm done?**

No, you're mixing up two numbers. In a multiagent session (beta), the roster is the list of agents the coordinator may call, and 20 caps how many entries that list has. It says nothing about how often an entry gets used. A coordinator with a single extractor on its roster can spawn that extractor for one document, then another, then a dozen more.

What bounds the spawning is the thread limit: every spawn runs in a child thread, and a session allows at most 25 child threads, idle ones included. For example, a two-entry roster could run 22 extractors and 3 verifiers, which reaches exactly 25. Going past that requires archiving finished threads.